**Does Claude Platform on AWS support SDK refusal retries for Mythos models?**

*We're moving to Claude Platform on AWS, and I'm checking whether the automatic retry after a refusal will cover the models we care about, including Claude Mythos 5.1.*

Claude Mythos 5.1 isn't covered, and neither is any other Mythos model. The feature you mean is client-side fallback, SDK middleware that retries a refused Messages API request on the next model in a list you set on the client.

On Claude Platform on AWS, it is in beta for nine models: Claude Fable 5.2, Claude Fable 5.1, Claude Fable 5, Claude Opus 5.6, Claude Opus 5.5, Claude Opus 5, Claude Sonnet 5.6, Claude Sonnet 5.5, and Claude Haiku 5.5.